# Worked example: pricing a long-context fast mode request

A developer sends 250,000 input tokens to the Claude Messages API with `speed: "fast"`, which turns on fast mode (up to 2.5x higher output tokens per second at premium pricing). The answer is 10,000 tokens long. What does the request cost?

**Step 1: find the rates.** Fast mode prices are in USD per million tokens (MTok).

| Model | Input | Output |
| --- | --- | --- |
| Claude Fable 5.2, Claude Mythos 5.2 | $16 | $80 |
| Claude Opus 5.6, Claude Opus 5.5 | $8 | $40 |
| Claude Opus 5 (research preview) | $10 | $50 |

**Step 2: consider the prompt length.** Fast mode is priced at a multiplier on standard rates over the full context window, and that includes requests above 200k input tokens. The 250,000-token prompt is covered by the table.

**Step 3: multiply.** The request uses 0.25 MTok of input and 0.01 MTok of output.

- Claude Opus 5.5: 0.25 × $8 + 0.01 × $40 = $2.40
- Claude Opus 5: 0.25 × $10 + 0.01 × $50 = $3.00
- Claude Fable 5.2: 0.25 × $16 + 0.01 × $80 = $4.80

**Step 4: add modifiers.** These totals assume neither prompt caching nor data residency pricing. Where prompt caching multipliers or the data residency multiplier are relevant, they apply on top of the fast mode price.

**Step 5: confirm who sets the price.** On Claude Models on Google Cloud (Google managed), Google Cloud determines fast mode prices, so use its figures for traffic on that platform.

To compare an estimate with real spending, use the Usage and Cost Analytics API, which tracks fast mode usage and costs across your organization.